**Q: Why does `anthropic.messages.create` appear twice, one nested in the other? Is my tracing double-reporting?**

Nothing is duplicated. In an OpenTelemetry trace of the Messages tool runner, the Anthropic SDK helper that runs your tools and sends their results back to Claude, each request has two spans with that name. The outer one is the client span from the SDK, and the inner one is the server span from the Claude API.

The SDK in your application emits each client span, the `anthropic.messages.tool_runner` span, and the `anthropic.custom_tool_use` span. You must set up SDK tracing to get those three kinds. Setting up both SDK and API tracing puts a request's client and server spans in one trace.